Once a minute, a car-wash booking service sends Claude a tiny test prompt to confirm that everything still responds. Those checks crowd the trace viewer, burying the customer requests that the team cares about. The Anthropic TypeScript SDK can build a client with OpenTelemetry tracing switched off: pass `false` as the `openTelemetry` option of the constructor.

```typescript
const client = new Anthropic();
const quietClient = new Anthropic({ openTelemetry: false });

await quietClient.messages.create({
  model: "claude-opus-5-6",
  max_tokens: 1024,
  messages: [{ role: "user", content: "Hello, Claude" }],
});
```

The setting belongs to the client it is passed to. The service routes its periodic check through `quietClient` and keeps customer bookings on `client`, which is built without that option. The same constructor option can also take an object, with `tracerProvider` and `traces`, when tracing should be configured and left on.